At a craft brewery, a batch-planning agent needs somewhere to run its scripts. The developer copies the setup that worked on hosted Claude Managed Agents, asks the company's own server for a cloud environment, and gets a `400` error back. Cloud environments aren't available on a self-hosted Claude Managed Agents server. The replacement is an environment of type `self_hosted`, with workers deployed for it. Workers are the processes that poll an environment for work.

A successful session start doesn't prove that the workers are in place. Sessions start even when no worker exists, then stall without any error at the first call that needs one. The brewery should keep a worker polling every environment it uses. MCP and web tools are the exception, as they don't need a worker.